**Q: I pasted a dozen great outputs from the winning version into my `/claude-api hillclimb` report. Is that the right kind of evidence?**

Fewer examples, shown in pairs, work better. Choose two or three cases, and for each one put the same prompt's transcript under the baseline next to its transcript under the winning version of your Claude-powered app. Outputs from the winner alone don't show what changed.

Select cases that illustrate the behavior your changes were targeting. With the before and after side by side, a reviewer can see the quality change with their own eyes and doesn't have to take the eval score on faith.